Seven partial summaries of one restaurant sublease sit in a Python list, and a food-hall operator's app has to turn them into a single overview. This is the combining step of meta-summarization, in which Claude summarizes chunks separately and then merges them through one more Claude API request.

Anthropic's example, which defaults to `claude-opus-5-6`, starts the merge prompt like this, with formatting instructions following:

```python
details_to_extract_str = "\n".join(details_to_extract)

final_summary_prompt = f"""
You are looking at the chunked summaries of multiple documents that are all related.
Combine the following summaries of the document from different truthful sources into a coherent overall summary:

<chunked_summaries>
{"".join(chunk_summaries)}
</chunked_summaries>

Focus on these key aspects:
{details_to_extract_str}
"""
```

The partial summaries are concatenated with `"".join(chunk_summaries)` and placed between `<chunked_summaries>` tags. The prompt describes them as related and truthful and asks for one coherent summary. The list of details to extract, joined one per line, tells Claude what the merged version should focus on.